**Q: Suppose the Claude API starts returning an error code that the TypeScript SDK has no class for. I assume I should write that class by hand and open a PR?**

No. CLAUDE.md, the contributor guide in the anthropics/anthropic-sdk-typescript repository, says the error for a status or a code is generated from the spec, so contributors don't hand-write one. A new one is a spec change. Generated code maps a response to an error by its HTTP status and, where the spec declares error codes, by its code, and the guide says to leave that mapping to it. A code that the current SDK version doesn't know gets the error for its status.